**Q: With the Zoom plugin's example `RecordingManager`, I have to resume a paused recording before I can stop it, don't I?**

No, `stop()` accepts a paused recording. The example `RecordingManager` class appears in the Zoom plugin's cloud recording guide for the Zoom Video SDK for Web, in Anthropic's knowledge-work-plugins repository. Its `stop()` throws only when the state is neither recording nor paused:

```javascript
async stop() {
  if (!this.isRecording() && !this.isPaused()) {
    throw new Error('Not currently recording');
  }

  await this.recordingClient.stopCloudRecording();
}
```

The other actions are also guarded by thrown errors. `start()` throws 'Cloud recording not available' if `canStartRecording()` is false, or 'Already recording' if recording is already running. `pause()` throws 'Not currently recording' unless recording, and `resume()` throws 'Recording not paused' unless paused.